# Forward Declarations and Opaque Pointers Compared

Two C++/CLI patterns in the UI Integration Guide for Zoom Video SDK Windows, from the Zoom plugin in Anthropic's knowledge-work-plugins repository, keep native SDK headers out of a wrapper's `.h` file. They differ in how the wrapper stores its native object.

Both fit the guide's template wrapper layout of four files: a header defining the managed ref class (`MyWrapper.h`), an implementation file (`MyWrapper.cpp`), `NativeCallbacks.h` for native callback classes that use gcroot to reach managed code, and the precompiled header `Stdafx.h`. The comparison concerns the first two.

| Aspect | Pattern 1: Basic Wrapper Structure | Pattern 2: Opaque void* Pointers |
|---|---|---|
| Goal | Expose a native C++ class to C# | Hide native types from managed headers |
| Member in `.h` | Raw typed pointer | `void*` |
| Native type in `.h` | Forward-declared only | Not used as a member type |
| Use in `.cpp` | Called through the pointer | Cast back with `static_cast` |

In Pattern 1, the header of the `public ref class` states `class NativeClass;` and holds `NativeClass* m_pNative;`. Native headers are included only in the `.cpp` file.

Pattern 2 removes the type from the member declaration:

```cpp
// .h file
private:
    void* m_pNativeSDK;     // Actually INativeSDK*
    void* m_pNativeSession; // Actually INativeSession*

// .cpp file
bool ManagedWrapper::JoinSession() {
    INativeSDK* sdk = static_cast<INativeSDK*>(m_pNativeSDK);
    INativeSession* session = sdk->joinSession(...);
    m_pNativeSession = static_cast<void*>(session);
    return session != nullptr;
}
```

The guide justifies Pattern 2 by noting that native SDK headers often have complex dependencies. Confining them to the `.cpp` file prevents header dependency leaks and compile errors in the C# projects that consume the wrapper.